**Several secrets in one vault, several servers on one agent**

With GitHub, Linear and Slack MCP servers declared on a single Claude Managed Agents agent, the vault (the credential store) ends up holding a credential for each. The platform tells them apart by URL: a credential is applied to the server whose URL it matches. Renewal is handled too, because these credentials refresh automatically. Both behaviors belong to MCP credentials, the kind created for MCP servers with `vaults.credentials.create()`.